`--debug-file` helps diagnose repeated restart failures in Claude Code. Start the program from your shell with the flag:

```bash
claude --debug-file claude-debug.log
```

If a restart from that session fails, `claude-debug.log` in the directory you started from records a `Failed to relaunch:` line containing the operating system's error. Include that line when you report the problem.